The director of a legal aid clinic wonders whether a gallery of AI tools for lawyers holds anything for tenants, immigrants or people with criminal records, or only for corporate departments. The Claude for Legal gallery, announced by Anthropic on October 28, 2026, includes nine access-to-justice artifacts, which are interactive tools that run and are shared in Claude. Five of the nine came from nonprofit and public interest organizations that Anthropic supported with Claude credits. Four groups account for those five: Zealous, Mobile Pathways and The Access Project built one each, and Rising for Justice built two. The director can browse them in the gallery in Claude.